The Datadog connector gives Claude Cowork operational context during the cloud cost anomaly workflow, the process that finds where a cloud bill jumped and explains why. Once it is connected, Claude can take a cost spike and correlate it with the traffic, the deploy, or the job that ran in the same time window.